Switching to a newer model in Claude Code is a good moment to confirm when your session will compact, because Anthropic may assign future models a different `auto` window, the per-model default. If you've just resumed an earlier conversation, let Claude reply first and check afterward. The check itself is the `/autocompact` command, entered without any size after it.